PDF support in Claude API citations works on a file's text. The API extracts that text, chunks it into sentences, and reports each cited passage by page number, with the first page numbered 1. The condition is that the PDF has text to extract. Claude can't cite images, and a PDF that is a scan of a document with no extractable text leaves nothing citable. For that reason the PDF type is described as best for PDF files with text content.